The pricing-promotions skill, used by the merchant agent in Anthropic's anthropics/commerce-agents repository, gives Claude three steps for a request that goes past a cap such as `max_price_delta_pct` or `max_promotion_discount_pct`. Claude names the cap, proposes a figure inside it in the text or as a chip, and stages that figure only once the operator picks it. The skill gives its reason: staging the over-cap figure to see whether it passes takes the choice away from the operator, and so does staging the capped figure in its place unasked.